Someone who wants to reach Thomson Reuters CoCounsel Legal while working in Claude can do so through a connector listed in the Claude marketplace. The company behind it is Thomson Reuters, and the listing sums up its purpose in one line: "Thomson Reuters CoCounsel Legal, in Claude." That marketplace entry goes by the same name as the product it brings in, CoCounsel Legal.